**I keep seeing Zoho Analytics Cloud mentioned alongside Claude. What is it supposed to do?**

Zoho Analytics Cloud is the title of a listing in the Claude marketplace, found at claude.com/marketplace/plugins/zohoanalytics. The listing presents the Zoho Analytics MCP Server in one sentence: it "lets AI assistants query and analyze business data using natural language." In other words, the stated purpose is that questions about business data can be handled in ordinary language, with the server connecting the AI assistant to the data. The same listing also refers to this integration as the Zoho Analytics MCP connector, and the page has an "Add to Claude" link.